**I'm sketching two Zoom tools. In one, people schedule and edit their own meetings. The other is a dashboard where an administrator looks across the whole account. Which kind of authorization fits each?**

They call for different OAuth types, according to the scopes reference in the Zoom plugin, a partner-built Claude plugin in anthropics/knowledge-work-plugins. Scopes are the permissions an app requests during OAuth authorization.

For the tool where a user manages their own meetings, the reference recommends User OAuth, with `meeting:write` as its example scope. That scope has no suffix, so it is limited to the current user's data.

For the admin dashboard covering all users, it recommends Admin OAuth, with `meeting:read:admin` as the example. The `:admin` suffix extends read access to all users in the account.